**Q: So this is odd. I added the output of `direnv export bash` to the env file my Claude Code hook writes, and now Claude's PowerShell commands see none of my variables, even the simple ones. Bash is fine. Bug?**

That is expected behavior. In Claude Code v2.1.296 or later, PowerShell commands receive variables from `CLAUDE_ENV_FILE` only when every line is blank, a `#` comment, or a plain assignment. A single line of another kind means PowerShell commands receive none of them, while Bash commands still receive all of them.

The `$'...'` strings that `direnv export bash` prints are such lines. So are a `source` command and `export PATH="$PATH:./node_modules/.bin"`, with its unescaped `$PATH`. To confirm the cause, run `claude --debug` and look for `Session environment is not all plain assignments`.